**Questions and answers: single statements and batches in the Redshift Data API**

The Amazon Redshift Data API accepts SQL through `ExecuteStatement` and through `BatchExecuteStatement`. These answers reflect the redshift-api skill in Anthropic's claude-tag-plugins repository.

*How do the two requests differ?* Both take the same connection fields. `ExecuteStatement` adds a `Sql` string, while `BatchExecuteStatement` adds a `Sqls` array:

```json
{"Sqls": ["CREATE TEMP TABLE tmp AS SELECT 1", "SELECT * FROM tmp"], "StatementName": "batch"}
```

*How large can a batch be?* It can hold up to 40 statements, and they run as a single transaction.

*How are values passed into the SQL?* `Parameters` is an array of name/value pairs. The entry `{"name": "id", "value": "42"}` is referenced in the SQL as `:id`.

*Does each statement in a batch get its own parameters?* No, one array is shared across the whole batch. A given statement can use just some of the parameters, provided that every parameter is referenced by at least one statement.

*Is there a limit on `StatementName`?* For `ExecuteStatement`, the maximum length is 500.

*What comes back?* `ExecuteStatement` returns a statement `Id` along with either `ClusterIdentifier` (provisioned cluster) or `WorkgroupName` (Serverless), whichever was used to connect. A batch returns a parent `Id`.

*Which `Id` fetches batch results?* `GetStatementResult` needs a sub-statement's `Id`. Calling `DescribeStatement` on the parent `Id` lists them in `SubStatements[]`, each formed from the parent ID plus `:1`, `:2` and so on.